**Ports 443 and 7844 in an MCP tunnel deployment**

Outbound traffic on 7844 TCP and 7844 UDP goes to the tunnel edge, and outbound traffic on 443 TCP goes to `api.anthropic.com`. A host must be able to make those connections to run the Docker Compose deployment of MCP tunnels for Claude Platform, which is in research preview. Connectivity to your own servers matters as well: one or more MCP servers have to be up, and the host must reach them at the addresses you configure in the proxy's `routes` setting.